**`/review` vs `/code-review` in Claude Code: what's the difference?**

There isn't one. `/review` is an alias of `/code-review`, and `/ship:review` is a second alias for the same command. Any of the three, run with no target, reviews your current diff. To point the review somewhere else, pass a pull request number, a branch, or a path:

```
/review 1234
```

That line reviews pull request 1234 instead of your local changes. When you want something more thorough than the ordinary review, run `/code-review ultra`, which performs a deep, multi-agent review in the cloud.